A web search that shows no `outcome` in a Swift app has a known cause in Claude for Foundation Models (beta). If the model called one of the app's client-side tools in the same turn, the result of the server tool, which runs on Anthropic's infrastructure, can arrive in a later response. The per-segment lookup on a `Transcript.Response` entry, `claudeServerToolActivity(for:)`, is meant for showing where a call happened, and here it returns only the call. To get each `ClaudeServerToolActivity` paired with its result, read the conversation-wide list, `session.transcript.claudeServerToolActivities`.